**`CLAUDE_CODE_PROVIDER_MANAGED_BY_HOST` and telemetry**

`CLAUDE_CODE_PROVIDER_MANAGED_BY_HOST` affects telemetry as well as routing. Host platforms that embed Claude Code and manage its model provider routing set this variable. Claude Code ordinarily opts out of telemetry automatically on third-party providers such as Amazon Bedrock, Claude Platform on AWS, Google Cloud's Agent Platform, and Microsoft Foundry. Once the variable is set, that automatic step is skipped, and telemetry follows the standard `DISABLE_TELEMETRY` opt-out.